**Q: What does Claude Code actually do when I give `/plugin install` a git repo address? Ours might have more than one plugin in it.**

The outcome depends on how many plugins the repository contains. With exactly one, Claude Code installs it at user scope, which enables it for you in every project on the machine, and then runs `/reload-plugins`. With several, it shows their names, and you pick one by running a second command:

```text
/plugin install <plugin>@<marketplace>
```

Installing from an address such as `your-org/deploy-helper` works in a terminal session on v2.1.337 or later. There's no confirmation step, so clone the repository and read the plugin's source beforehand.